On-demand compaction requests do not count as conversation turns, which means a pending user question goes unanswered. This Claude API beta (header `compact-2026-09-04`) returns a summary and nothing else. In an example about a recipe app, run on `claude-opus-5-6`, the history closes with the user wanting field names for the Recipe entity. The response proposes no names. Its summary just notes: "The user then asked for field names for Recipe."